**Reference note: the points where Claude Desktop asks for your approval**

Claude Desktop connected to Claude for Government pauses for confirmation at several points. Each prompt has its own button.

**At first sign-in: Approve.** After you select **Sign in with your organization**, Claude shows a pairing code and opens the browser. You enter your work email, select **Continue**, sign in as usual at your agency, and acknowledge the system-use notification. Select **Approve** once you have checked that the browser's code matches Claude's. If the app then asks you to confirm the account, verify the email address and select **Continue**.

**In an imported conversation: Trust and resume.** Conversations copied from Claude for Government Web appear in the sidebar. You continue one by sending a message, and Claude asks for confirmation the first time in each conversation.

**In an imported project: Review instructions or Use as is.** Imported projects are listed under **Projects**. One that had instructions carries a notice, and Claude does not follow those instructions until they are accepted. The first button lets you edit and save them, and the second accepts them unchanged.

**Before a web search: Allow once.** Web search works only if your organization has turned it on. By default, Claude displays each search it wants to run and waits for you to allow or decline it.

**When adding a folder: Allow.** In version 4 or later, users with folder access (not everyone has it) add a folder through **Project or folder** under the message box. Claude asks whether it may change files there. It then carries out the steps toward your described outcome on its own, and by default asks before using another folder.